**Q: Our security research group runs `claude-mythos-5` today. Is the upgrade to the 5.2 version just a one-line string swap?**

The string does change, but check access first. Claude Mythos 5.2, model ID `claude-mythos-5-2`, is the counterpart to Claude Fable 5.2 and has the same capabilities. It is offered only to organizations that Anthropic has verified through one of its verification programs, the Cyber Verification Program being one example. Before you edit any model ID, confirm that your organization has access to Claude Mythos 5.2. Once you have that confirmation, the Python edit looks like this:

```python
model = "claude-mythos-5"  # Before
model = "claude-mythos-5-2"  # After
```

Several breaking changes come with the move as well, including a 400 error for forced tool choice.